**Where `ANTHROPIC_BASE_URL` can come from**

`ANTHROPIC_BASE_URL`, the variable that puts a Claude Code session on an LLM gateway, has more than one possible origin. A developer's shell can supply it, and so can a settings file, including the `.claude/settings.json` file in a repository. Wherever it comes from, the resulting gateway session can run dynamic workflows even when they're turned off on the Claude Code admin settings page (claude.ai/admin-settings/claude-code).